In Anthropic's anthropics/financial-services repository, the earnings-analysis skill defines an earnings update as a fast-turnaround report. It is to be published within 24-48 hours of the earnings release, a turnaround of 1-2 days. The audience is clients already familiar with the company, so the report does not rehash company background extensively. It covers what is new: whether results beat or missed estimates, key metrics, updated estimates and the impact on the investment thesis.